**Comparison: two Claude workflows at Impel**

Impel, a vertical AI company that serves automotive dealers and OEMs, runs Claude in both its support and account organizations. The figures below come from Anthropic's customer story on Impel.

| | Support triage agents | Monthly business review briefs |
|---|---|---|
| Who benefits | Support reps | Account teams |
| What Claude draws on | Open cases, read against account history | Data in Snowflake |
| What Claude produces | Draft resolution notes | A draft brief that surfaces the moments worth spotlighting |
| Reported result | 20% more cases handled | About 30 minutes per review, down from 3 to 4 hours |

The two workflows share a shape. Claude reads company records and writes a draft, which is a resolution note in one case and a dealer review brief in the other. They differ in how the gain is measured. Support counts throughput, meaning how many more cases reps handle. Account teams count preparation time, and the story summarizes that drop as 85% less prep time per dealer business review. Account reps used to assemble every review by hand.

Rob Murphy, Impel's CMO, draws a third comparison, between Impel's internal effort and what it sells. He sees the whole Claude effort as a mirror of the company's pitch to dealers. "Our entire business is about bringing highly specialized vertical AI solutions to dealers and OEMs," he said. In his view, the work done with Anthropic's models and tools has delivered the same impact Impel has with dealers, which he lists as a better employee experience, business results, and improved relationships with customers.